On older Claude Code builds, the debug log was the only place that reported a failed fetch of an organization's remote, server-managed settings. Anyone investigating such a failure on one of those builds has to look in that log, since nothing else reported it. This debug-log-only behavior belongs to versions of Claude Code before v2.1.248.